`environment_archived` is what the Claude Tag API (beta, Claude Enterprise organizations only) returns when the environment setting names an environment that has been archived. It belongs to the settings and channel errors and has status `400`. The message is:

```text
settings.environment_id: the environment is archived
```

To fix the request, put the ID of an active environment in `settings.environment_id`.